**Q: I only have an hour to cite-check an AI impact assessment that Claude drafted with the claude-for-legal plugin. Which citations are the most likely to be made up?**

Start with those tagged `[verify-pinpoint]`. The `aia-generation` skill in Anthropic's `ai-governance-legal` plugin uses that tag for pinpoint citations from model knowledge, meaning references to a precise spot in a law. Its examples are specific EU AI Act article numbers, annex references, Colorado AI Act subsections, NYC LL 144 rule sections and sub-paragraph letters. According to the skill, these carry the highest fabrication risk and should always be verified against a primary source. The other model-knowledge tiers are `[verify]` and `[settled]`, and the skill still expects `[settled]` citations to be verified before certifying.